**What's the CLI command to set retention to none on `bedrock-runtime`?**

For an Amazon Bedrock account that you're setting up to offer zero data retention (ZDR) on Claude models to end customers, run:

```bash
aws bedrock put-account-data-retention --mode none --region us-east-1
```

With the mode at `none`, Bedrock blocks any model that would store requests or responses. The command covers the `bedrock-runtime` endpoint, and `bedrock-mantle` has its own setting. Set the mode in each AWS region that you use, and only in accounts that have ZDR.

Check your models and note the current mode before you run it. Leave the mode unchanged if the account or project serves Claude Fable, because `none` can block Claude Fable. If you set up the account or a project for Enterprise Frontier Safeguards, ask your Anthropic account team first.